A file that sat on a user's machine but was never sent to the Claude API will not turn up in a session transcript, and neither will other activity that never reached the API. Reviewers see file and network actions only where tool calls and their results reveal them. The reason is how local sessions are recorded for the Claude Enterprise Compliance API: Anthropic captures the client's existing requests server-side, with nothing placed on the device and nothing extra gathered.